**Which advisor errors come from limits on my own conversation?**

*I'm new to this. Some codes look like server trouble, but two seem to depend on my transcript or settings.*

Those two are `prompt_too_long` and `max_uses_exceeded`. Claude's advisor tool (beta, Messages API) has a second model, the advisor, read the conversation transcript and guide the executor model. `prompt_too_long` means that transcript exceeded the advisor model's context window. `max_uses_exceeded` means the turn reached the `max_uses` cap that you set on the tool definition, and every later advisor call in that turn gets the same error. A turn can cover several requests, for example when you resume after `pause_turn`. Both codes appear inside the `advisor_tool_result` block, and the request itself succeeds.